**`limit`, `next_page`, `page`: the paging vocabulary of the Files API**

`limit`, `next_page` and `page` together control pagination on the Claude Files API list endpoint. `limit` is a request parameter setting the most files one response may hold; it defaults to 20 and can be raised to 1,000. `next_page` appears in the response and is a cursor, a marker for where the listing continues. `page` is the request parameter that accepts that cursor, and a request carrying it returns the following page of files.